**Q: My default `python3` is the wrong version for tau2-bench. What is Claude Code meant to do about that during the workshop setup?**

It should look at what you already have first. When `python3` is not 3.12 or 3.13, the τ-bench setup guide for Anthropic's Picking the Right Model workshop has Claude Code list the installed interpreters and pick the qualifying one that needs the fewest workarounds, before installing anything new:

```bash
which -a python3
uv python list
pyenv versions
```

If nothing qualifies and a new interpreter is downloaded, it should be verified with `python3.12 --version` before anything is built on it. The guide's reason is that OS security policy, corporate endpoint tooling or quarantine flags can block downloaded binaries, and the resulting failure (SIGKILL, exit 137) does not explain why.